A travel booking company planned to let its MCP tunnel for Claude Enterprise generate certificates automatically, so an Owner created a setup token. The infrastructure team then decided to supply its own certificates for the Docker Compose deployment, and the token is left over.

Deal with it before setting up certificates. Until a setup token is revoked or expires, its holder can add or revoke a certificate authority (CA) on the tunnel. With either of the own-certificate options, "your own CA" or "your own server certificate", the first step is to revoke the token and check the tunnel's CAs.

An Owner revokes it under **Setup tokens** on the tunnel's page. The engineer prints each install's CA fingerprint, and the Owner compares them with **Certificates**, because revoking a token leaves any CA it added in place.